**How to get a job-post-builder offer letter ready to send**

These steps apply to an offer letter built from `offer-letter-template.md`, the reference file that the job-post-builder skill in Anthropic's Small Business plugin (repository anthropics/knowledge-work-plugins) uses as the base for its offer letter .docx.

1. **Obtain legal review.** The template warns that qualified legal counsel must review it before it is used in any employment context. Its reason is that employment law differs by jurisdiction, and so do compensation ranges, equity terms and at-will provisions.

2. **Work through the bracketed fields.** Replace each field, such as `[CANDIDATE FULL NAME]` or `[PROPOSED START DATE]`, with its actual value. Where a value is not yet known, leave the placeholder in and mark it clearly, so that anyone reading the draft can see what must still be completed before sending.

3. **Verify the pay.** The Compensation section gives the starting base salary as an annual salary or an hourly rate, paid bi-weekly, semi-monthly or monthly. The template's field reference, a table describing each field, says of this figure: "Confirmed comp — verify with HR".

4. **Set the expiration date.** The Acceptance section asks the candidate to sign and return the letter by an offer expiration date. According to the field reference, that date is typically 3–5 business days from sending.

5. **Add the signing link.** Upload the .docx to DocuSign first. Then paste the envelope link over the line below, before the letter is sent:

```
[DOCUSIGN ENVELOPE LINK — paste here before sending]
```